**Working out how spans nest in Claude Platform traces**

*There's a span in my Claude Platform OpenTelemetry trace that I don't recognize. How do I learn what it hangs under and what its attributes are, short of guessing?*

Look it up by name in the span reference, `https://platform.claude.com/docs/en/api/opentelemetry/spans.md`. OpenTelemetry spans on Claude Platform each have a name and attributes, and they are arranged as parents and children. The reference lists all of this, so you can find the span's parent, any child spans beneath it, and the attributes it carries. To search it locally, fetch the Markdown:

```bash
curl https://platform.claude.com/docs/en/api/opentelemetry/spans.md
```